**The last call in the batch is a harmless screenshot. May I run it after an earlier failure?**

Claude sent `left_click`, `type`, `screenshot` in one turn through `computer_toolset_20260801`, and the click failed. Skipping the typing makes sense, but the screenshot changes nothing.

**Answer:** Skip it as well. With the Claude API's computer use tool, several calls in one turn form a batch action, and Claude plans them assuming each earlier one succeeds. Execute them in the order they appear in the response and stop executing at the first failure. Skipping doesn't mean staying silent: the click gets an error result, and both `type` and `screenshot` still get a `tool_result` with `"toolset_name": "computer"`, `is_error: true`, and the content "Not executed: an earlier computer action in this turn failed."